Once Claude starts a thread in a Claude Code project, the thread stays there. Moving it to a different project, copying it there, and detaching it as a standalone session are all unavailable. Work can travel inward, though, in Projects, a public beta on Pro, Max, Ultra, Team, and Enterprise plans. For a chat or cloud session, pick **Move to project**; some session menus offer **Continue in project** in its place.